Only some changes fail in the tool that a wind farm operator's developer wrote to manage Claude in Slack. Several `POST` requests succeed, while others return `403` with this message:

```text
this organization's compliance configuration does not let Claude Tag store anything new
```

That is the code `compliance_configuration_restricted` from the Claude Tag API, a beta for Claude Enterprise organizations only. It has two causes, and the pattern of failures separates them. A restricted compliance configuration, such as zero data retention, blocks every `POST`, including one that only clears a value. A customer-managed encryption key (CMEK) is narrower: the API can refuse some requests. Because part of this developer's `POST` traffic passes, the encryption key is the cause that fits.

Under either cause, the Anthropic account team is the one to ask what the organization can change.